Nikhil, a developer at an online tutoring company, would like to pull named values out of the identity claims his pipeline presents when it requests Anthropic tokens. He adds a small map of expressions to his update and receives a 400.

He has found the `attributes` body parameter of the Claude API's Update Federation Rule endpoint, `POST /v1/organizations/federation_rules/{federation_rule_id}`, which edits the federation rule that binds his external OIDC identity to Anthropic. The parameter is meant to replace a set of CEL expressions in the form `{name: expr}`, each extracting a named value from claims, and sending null clears them. It is not yet supported, however, and any non-empty value is rejected with 400.

Nikhil removes `attributes` from the request body. Since the update is partial, he can still send the other fields he meant to change, such as `description` or `token_lifetime_seconds`.